A freelance consultant has finished reviewing a client's Bing ads and holds a long list of findings. The client's question is practical: what comes first, who does it, and when will the results be checked? The `microsoft-ads-action-plan` skill answers that need. It belongs to Microsoft Ads Optimizer, a plugin by Automations.app in the Claude marketplace, and it turns a Microsoft Ads audit into a prioritized Bing PPC (pay-per-click) optimization roadmap. The roadmap carries four things: evidence, owners, proposed tests and check dates. Priorities settle the order of work, owners settle who is responsible, and check dates settle when to look again. The skill starts from an audit, and the same plugin has `microsoft-ads-account-audit` for auditing accounts. Both are among its 11 read-only agent skills.